One of the keys Oskar uses to manage his Claude Code background sessions collides with a shortcut in his terminal setup, and he assumes the session list's keys are fixed.

Some of them can be changed. In agent view, the screen opened with `claude agents`, the shortcuts that have an action in the `Agents` context follow his `keybindings.json`, the file where Claude Code key bindings are customized. If the colliding shortcut has such an action, he can rebind it there.

`Ctrl+G`, which opens the dispatch prompt in `$VISUAL` or `$EDITOR`, follows the file too, but through a different context. It uses the `Chat` context's `chat:externalEditor` binding, so that is the entry to change when he wants another key for the external editor.

Agent view is in research preview, and its interface and keyboard shortcuts may change as the feature evolves.